**Five habits for automating GitHub work with Claude**

Anyone writing a workflow prompt for Claude is advised to make it specific, to say what format the output should take, and to define clearly what counts as success. Context about the repository should be supplied too. Feedback tied to particular code should be delivered as inline comments. Together these five recommendations form the "Best Practices" list under "Tips for All Solutions" in the Claude Code Action solutions guide, found at `docs/solutions.md`.